Field technicians troubleshoot wind turbines through a tablet assistant built on the Claude API. A session runs dozens of turns, early messages hold bulky diagnostic logs, and the tablets upload over a weak connection. Every turn sends the whole pile again.

This workload matches a message thread, which lets each call after the first send only new messages. Three conditions decide the fit. There must be many calls over one growing history. That history must be append-only, meaning nothing already sent gets edited. And there must be something heavy to leave out: a long accumulated prompt, large payloads or a slow uplink.

Timing matters too. The gaps between calls must be shorter than a thread lasts, and those gaps include tool time and the user's pauses. The developer should check how long technicians step away between messages, for instance while climbing a tower, against the thread's lifetime.